# Briefing: The launch of Claude Academy

**The announcement.** Anthropic published a post titled "Anthropic's approach to teaching and learning AI" on August 20, 2026. It explained why the company was launching Claude Academy and how Anthropic's own way of teaching and learning had influenced its development. Claude Academy supplies the educational tools that people need to learn to use AI effectively, and Anthropic presented it as its way of scaling AI instruction to millions of learners worldwide.

**The existing audience.** According to the post, millions of people come to Anthropic.com each month to learn how to use AI. Anthropic called this "a tremendous responsibility" and said it has a team of educators dedicated to producing materials on using AI safely, effectively, and with intention.

**The case for acting now.** Anthropic argued that as model intelligence continues to evolve, it becomes more urgent for everyone to understand safe and effective AI use. In its view, AI education does several things:

- It helps people accomplish more.
- It helps them make informed decisions about how they want AI to show up in their communities and workplaces.
- It helps individuals and organizations take advantage of potential benefits, such as less manual work, new ways of working, and upskilling in new areas, while mitigating some of the risk.

**Intended users and access.** Claude Academy addresses two groups: individuals who use AI in their day-to-day lives, and leaders who are driving organizational transformation. Learners reach it at academy.claude.com or through the "Learn more" tab in the Claude profile menu. It recommends courses based on a learner's areas of interest and completed learning, and it tracks course completion and badges.